Row pruning and column pruning in the model × effort cost walk, an eval-driven search for a cheaper Claude setup, rest on different grounds. Rows are model tiers and columns are effort levels. A pass at tier k and effort e removes the rest of row k purely on cost, since every higher-effort cell costs more than the pass. That holds even when quality is non-monotonic in effort. A fail at the same spot presumes that all lower tiers fail at effort e too, and this depends on the tier-monotonicity assumption.